An engineering manager is happy for Claude Code to launch helper agents, but she doesn't want those helpers running on Opus. Blocking the whole tool would be too blunt, so she has been reminding people in chat.

Permission rules can look inside a tool call. Claude Code 2.1.178 (June 15, 2026) added the `Tool(param:value)` syntax, which matches a tool's input parameters and accepts `*` as a wildcard. The tool name goes first, then the parameter and the value to match in parentheses. The helpers are subagents, and the rule for blocking Opus subagents is:

```
Agent(model:opus)
```

Here `Agent` is the tool, `model` is the input parameter and `opus` is the value. The rule targets calls that request Opus, leaving the Agent tool itself available. The syntax needs version 2.1.178 or later.